Enabling MCP servers or web tools for just one session is a move the openshell-policy threat model (anthropics/claude-quickstarts) anticipates from whoever creates Claude Managed Agents sessions. A check inspects the resolved agent and refuses it. If the creator makes the change once the current work item has already been admitted, it goes uncaught until the following one arrives. The check is called `admit`.